**Must the S3 bucket exist before I tell Anthropic about it?**

*Our infrastructure team hasn't created anything yet, so I've been holding off on the API call. I assumed it would need a real bucket to point at.*

You don't have to wait. For customer-owned storage under Enterprise Frontier Safeguards (in beta), the Admin API lets you register an Amazon S3 bucket ahead of creating it. Registration produces an External Storage, which is Anthropic's record of the bucket and not the bucket itself. The Claude Console then takes the details you registered and uses them to fill in your setup file. That file comes from the Console even when you script the other steps through the API.